**Does the call for adding a service account to a workspace have any error codes of its own, and where in the response would I find one?**

It has one. The Claude API's beta Create Service Account Workspace Member endpoint, `POST /v1/organizations/workspaces/{workspace_id}/service_accounts`, can respond with the error code `sandbox_egress_restricted`, which arrives with HTTP status 403.

You read the code from the response body, where it is the value of `error.details.error_code`. To detect this case, compare that field with `sandbox_egress_restricted`.

Your error handling should cover more than that single code. Like any Claude API method, this endpoint can also return the general HTTP errors, and it answers with a 400 when the target workspace is archived.